**New here: do I ask the agent to run `git clone` itself?**

I want a self-hosted Claude Managed Agents session to open with our code already there.

**Answer:** Have the session start with the clone in place. In the request that creates the session, add a resource of type `github_repository` that carries two things: the repository's HTTPS URL and an access token. The repository is then cloned into the session's sandbox, where the agent can read the code. The same resource type serves any Git host, provided the host is one you've allowed in the server's settings file.

Before attaching, look at who has commit rights. Anyone who can commit to the repository can instruct the agent through the skills in its `.claude/skills` directory.